Claude Fable 5's limits were still an open question for Cursor engineer Nate Schmidt as of July 2026, when Anthropic published its customer story about Cursor. His next experiment was to be days-to-weeks runs, to see how long the model could manage a back-end system unattended. Inside Cursor, the team was using it to hunt performance bottlenecks and user pain points proactively rather than waiting for reports, and to build more sophisticated, closer-to-reality eval environments.